Data sharing is something an organization can turn on for a Claude model on Google Cloud's Agent Platform. In a Claude Desktop on third-party (3P) deployment, where Claude Desktop uses the organization's chosen inference provider, data sharing gives Anthropic access to users' prompts to that model and to the model's responses. It is the exception to the usual rule on this provider, under which Claude Desktop on 3P sends Anthropic no user data, prompts, or completions and Anthropic does not interact with uploaded protected health information (PHI).